**Passing is passing, right? My rule has always been that any Claude config above the quality bar becomes the new one to beat.**

That rule is unsafe near the bar. In the model × effort cost walk, the config to beat is the incumbent, and its cost prunes other cells. When a cell clears the pre-registered floor by a margin inside the noise bar, meaning the run-to-run score variation, run it a second time before promoting it. On a measured frontier-hard eval, a medium-effort configuration passed by one point, at 11 of 20, and later scored 6 of 20 with nothing changed. A lucky pass is the expensive mistake, since it can prune the true winner long before the final confirm exposes the error.